The ZDR terms matter only for zero data retention (ZDR). On certain Claude models, a platform needs these terms before it offers end customers ZDR in promptable offerings. A platform that offers any model with standard data retention doesn't need them. Your Anthropic account team can tell you whether the requirement applies to the models you offer, and by what date to set up user profiles, the Claude Platform records that separate each end customer's requests.